**Briefing for a product manager: quoting a price for very long documents**

A feature that summarizes book-length manuscripts through the Claude API needs a cost per document. How that cost grows with length depends on the model.

**Models with one rate.** Claude Mythos Preview and Claude 4.6 and later models, apart from Claude Haiku 5.5, include the whole 1M token context window at standard pricing. Each token of a 900k-token request costs what a token of a 9k-token request costs. At Claude Sonnet 5.6's base input price of $2 per million tokens (MTok), 9k input tokens cost $0.018 and 900k cost $1.80.

**Discounts on those models.** Prompt caching (reusing an already processed part of a prompt) and batch processing (asynchronous requests at 50 percent off) keep their standard rates at any point in the window. For 900k tokens on Claude Sonnet 5.6:

| How the tokens are sent | Rate | Cost |
| --- | --- | --- |
| Standard input | $2 / MTok | $1.80 |
| Batch API input | $1 / MTok | $0.90 |
| Cache read | $0.10 / MTok | $0.09 |

The cache read rate differs by model, so look it up again if the model changes.

**The exception.** Claude Haiku 5.5 is priced by prompt length, which counts every input token, cached or not. In the Batch API, a prompt of up to 100,000 tokens pays $0.05 / MTok for input and $0.25 / MTok for output. A prompt over 100,000 tokens pays $0.25 / MTok and $1.25 / MTok, five times as much. An uncached 80,000-token manuscript therefore costs $0.004 in batch input, while a 160,000-token one costs $0.04. A quote based on Claude Haiku 5.5 needs two lines, one for each side of the threshold.